**Left Claude Code waiting for my usage limit to reset, closed the laptop lid overnight, and in the morning nothing had resumed. What happened?**

A long sleep changes how the wait ends. Normally, Claude Code (v2.1.234 or later, in an interactive session signed in with a claude.ai subscription) picks the task back up by itself when the limit resets. But when the computer sleeps for more than about 30 minutes and the reset happens during that sleep, the first status line reads `Your usage limit has reset` and Claude Code holds until you press `Enter`.

Both conditions have to be met for that pause. If the sleep was shorter, or the machine woke before the reset time, Claude Code resumes the task without any keypress from you.